On Microsoft Foundry and Claude Platform on AWS, selecting Claude Opus 4.5 takes a model ID with no date in it: `claude-opus-4-5`. The Claude API recognizes that string too, as an alias. Claude Models on Google Cloud (Anthropic managed) follows the other pattern and identifies the model with the date suffix included, as `claude-opus-4-5-20251101`, which matches the Claude API's own model ID exactly. Claude Opus 4.5 is deprecated and retires on January 22, 2027.